**The three read actions for telemetry destinations**

`ListAccountTelemetryDestinations`, `GetAccountTelemetryDestination` and `ListAccountTelemetryDestinationWorkspaces` authorize the `GET` routes for telemetry destinations, which export an organization's telemetry, on Claude Platform on AWS:

```text
ListAccountTelemetryDestinations
  GET /v1/organizations/telemetry_destinations
GetAccountTelemetryDestination
  GET /v1/organizations/telemetry_destinations/{id}
ListAccountTelemetryDestinationWorkspaces
  GET /v1/organizations/telemetry_destinations/{id}/workspaces
```

All three IAM actions are account-scoped. A workspace ARN has no effect on them, and the statement that grants them takes `Resource: "*"`.